Each morning a wholesale bakery's Python function on Lambda should turn orders into a production briefing with Claude. The function already uses boto3, and its developer needs AWS to vouch for it in a form that the Claude API accepts.

Workload Identity Federation (WIF) takes an AWS-signed OIDC identity token, which the AWS STS `GetWebIdentityToken` API issues using the function's ambient AWS credentials. In boto3 the call is:

```python
import boto3

sts = boto3.client("sts", region_name="us-east-1")
resp = sts.get_web_identity_token(
    Audience=["https://api.anthropic.com"],
    SigningAlgorithm="RS256",
    DurationSeconds=300,
)
token = resp["WebIdentityToken"]
```

`Audience` is a list, even with a single entry. The token itself is in the response's `WebIdentityToken` field. The client names a region because the API exists only on regional STS endpoints. The call also depends on outbound web identity federation being enabled for the AWS account and on the function's IAM role being allowed `sts:GetWebIdentityToken`.